A new hire on a hotel-concierge chatbot team, Ravi, notices that the same model is named differently in two services. One sends `claude-sonnet-5-5` to the Claude API, and the other sends `anthropic.claude-sonnet-5-5` to Amazon Bedrock. In stand-up a colleague also mentions "aliases" and "pinned snapshots", and Ravi starts searching for three separate explanations.

Both strings are correct model IDs for Claude Sonnet 5.5, each on its own platform. Amazon Bedrock (bedrock-runtime) uses a third form, `global.anthropic.claude-sonnet-5-5`.

For the concepts behind the names, Claude Platform has one page, "Model IDs and versioning", which explains how model IDs, aliases and pinned snapshots work:

https://platform.claude.com/docs/en/about-claude/models/model-ids-and-versions

Because all three topics are covered together, Ravi can read it once and follow the whole stand-up discussion before he edits either service's model setting.